`/review-commerce-agent` is the command in the Claude for commerce plugin for Claude Code that targets an agent you already run.

```
/review-commerce-agent
```

It begins by mapping that agent. Next it compares the agent with the reference, meaning the open-source blueprint's implementation of shopping and merchant agents. It then converts the parts you pick, so the choice of what changes stays with you.